The phone rings at a driving school, and the caller, who has never been a student there, wants a first lesson on Thursday. The receptionist keeps lessons in a GoHighLevel calendar and wonders whether Claude can enter a visit for someone brand new.

With MakeBox's Appointment Booking for GoHighLevel plugin, the `book-appointment` skill does this. It books an appointment in a GoHighLevel calendar for an existing or a new customer, so the caller does not have to be a returning student. The booking is made after approval.

The skill's description says to use it when someone says book, schedule, put in the calendar, make an appointment, sign up or add a visit. The receptionist asks to put the Thursday lesson in the calendar and then approves it.